A researcher keeps several Claude Code sessions open on one laptop and lets them pass messages to each other. On earlier versions, the exchange stalled after roughly twenty messages until she typed something.

Claude Code 2.1.323 raised two limits behind this. The number of messages each of a user's sessions on the same machine can send the others without a prompt from the user went from about 20 to 100,000. Separately, the number of messages a Claude Desktop Code tab session can send to the user's other sessions before it waits for the user to type again went from 20 to 100,000. With 2.1.323, her sessions can keep messaging each other far longer before needing her input, since both ceilings now stand at 100,000.